`session.status_terminated` has two possible causes in Claude Managed Agents (beta): an unrecoverable error, or the session being archived. The event alone therefore doesn't prove a failure. Its thread-level relative, `session.thread_status_terminated`, marks a thread that accepts no further input. Causes include archiving and an unrecoverable error, and an advisor thread also terminates once its consultation ends.